Pointing Claude at lines 5 through 10 of `app.ts` takes a reference written as `@app.ts#5-10`. The Claude Code extension for VS Code can insert such a line reference for you. Highlight the lines you mean in the editor and use the keyboard shortcut, which is `Alt+K` for Windows and Linux and `Option+K` for Mac.